**Q: How does a Linux Zoom bot get hold of video frames to record them?**

The Meeting SDK Linux high-level scenarios guide in the Zoom plugin, a partner-built plugin in the anthropics/knowledge-work-plugins repository, does this with a delegate, meaning a callback class the SDK calls. Its recording bot derives a class from `IZoomSDKRendererDelegate` and overrides `onRawDataFrameReceived(YUVRawDataI420* data)`, which receives each raw frame:

```cpp
class VideoRecorderDelegate : public IZoomSDKRendererDelegate {
    std::ofstream videoFile;

    void onRawDataFrameReceived(YUVRawDataI420* data) override {
        // write the frame to videoFile
    }
};
```

Order matters in this pattern. The bot subscribes to video and audio only after it has joined the meeting and started raw recording.